The subagent depth limit in Claude Code caps how many layers of subagents can exist below the main conversation, three by default. When a subagent sits at that limit, Claude Code withholds the `Agent` tool, which is the tool used to spawn subagents. That subagent then completes its delegated work itself and returns a single summary. Forks, the subagents that don't start from a fresh context, are treated differently: a fork at the limit still has `Agent` in its inherited tool list, but calling it returns an error instead of spawning anything.